**Q: I'd rather not paste Claude Haiku 4.5's limits into a config file by hand. Can my code look them up?**

Yes. The Models API lets you query a model's limits and capabilities programmatically, and that includes Claude Haiku 4.5. Your application can ask the API for this information instead of relying on values someone typed in.

For a sanity check, the published figures for Claude Haiku 4.5 are a 200K-token context window and a 64K-token maximum output on the synchronous Messages API. On the Claude API the model's ID is `claude-haiku-4-5-20251001`. A lookup is handy if you later migrate from this legacy model to Claude Haiku 5.5, where those limits are 1M and 128K tokens.